A successful upgrade doesn't put the database of self-hosted Claude Managed Agents on Docker Compose out of reach of the previous release's directory. There is a single stack, and the old and new directories both control it. Which of the two you're in therefore makes no difference to the outcome: your database is deleted in either place by `docker compose down -v`.